To compare newer Claude models on real terminal chores, a language-school's IT developer is building a small benchmark harness and has to fill in its model list. Each entry must work with the bash tool on Claude Platform, the client tool through which Claude requests commands for the application to run.

Alongside several Claude 4-generation models, the bash tool supports these:

- Opus: `claude-opus-5`, `claude-opus-5-5`, `claude-opus-5-6`
- Sonnet: `claude-sonnet-5`, `claude-sonnet-5-5`, `claude-sonnet-5-6`
- Haiku: `claude-haiku-5-5`
- Fable: `claude-fable-5`, `claude-fable-5-1`, `claude-fable-5-2`
- Mythos: `claude-mythos-5`, `claude-mythos-5-1`, `claude-mythos-5-2`, `claude-mythos-preview`

The harness can loop over those fourteen identifiers, changing the `model` value on each request while the `tools` entry stays `{"type": "bash_20250124", "name": "bash"}`. Since Claude never executes a command itself, the harness also supplies the bash session and returns each command's output in a `tool_result` block.